Three hours of practical, in-person generative AI training, delivered by one company's leadership team directly to other CEOs and C-suite executives, make up a session of a peer-to-peer masterclass that Quantium offers. Justin Spratt, Executive, AI Partnerships at Quantium, said in a Q&A with Anthropic that the firm had also taken it to clients, teaching their leadership teams to apply generative AI in their own roles. Quantium calls the masterclass AI Executive Edge.